**Why part of a document is enough for an index summary**

An initial relevance ranking does not require a document's full text, so a quick summary of a subset of it can serve as the index entry. One constraint applies to the collection as a whole: every summary, taken together, has to fit inside the context window of the language model in use. These two points describe the opening steps, document summarization and context window optimization, of a Retrieval-Augmented Generation method in the Claude Cookbook's "Summarization with Claude" guide (published August 7, 2024) called Summary Indexed Documents.